No restart is required for a Ruby application after its sign-in token has been refreshed. Suppose the access token stored by `ant auth login` expired and you renewed it with `ant auth print-credentials --access-token > /dev/null`. The next request the application sends to the Claude API uses the fresh token, because the Anthropic Ruby SDK reads it at that point.